**What macOS must allow before Claude can see and click**

On its first attempt to operate a Mac from the Claude Code CLI, Claude needs the ability to view the display and the ability to click, type, and scroll. Viewing comes from the Screen Recording permission, after which macOS might ask for Claude Code to be restarted. Input comes from the Accessibility permission. The prompt links to System Settings, and **Try again** continues once both are in place. This is the permission step of computer use, offered on macOS 14 and up for Pro, Max, and Ultra plans and as a Team and Enterprise public beta.